Supported models for the Claude Messages API, grouped by family, are these:

- Fable: `claude-fable-5-2`, `claude-fable-5-1`, `claude-fable-5`
- Mythos: `claude-mythos-5-2`, `claude-mythos-5-1`, `claude-mythos-5`, `claude-mythos-preview`
- Opus: `claude-opus-5-6`, `claude-opus-5-5`, `claude-opus-5`, `claude-opus-4-8`, `claude-opus-4-7`, `claude-opus-4-6`, `claude-opus-4-5-20251101`
- Sonnet: `claude-sonnet-5-6`, `claude-sonnet-5-5`, `claude-sonnet-5`, `claude-sonnet-4-6`
- Haiku: `claude-haiku-5-5`, `claude-haiku-4-5-20251001`

A request names the model that it wants in the `model` parameter, for example `model="claude-opus-5-6"` in the Python SDK.